# What each marketplace POST leaves behind

Three marketplace endpoints in the Plugins API for Claude Enterprise organizations use `POST`, and they differ sharply in side effects.

| | Update `/plugin_marketplaces/{marketplace_id}` | `/plugin_marketplaces/validate_repository` and `/plugin_marketplaces/validate_archive` |
| --- | --- | --- |
| Purpose | Sets the default installation setting | Preview what a synchronization would do |
| Lasting state | A stored default | None: nothing is connected or stored |
| Record | One `marketplace_updated` event per change | Nothing on the Activity Feed |
| Scope | `write:plugins` | `read:plugins` or `write:plugins` |

All paths sit under `/v1/organizations`.

The update is the one to treat with care. Its single, required field is `default_installation_preference`, and `null` is not a value it can return to, so the first default cannot be undone by clearing it; claude.ai follows the same rule. In the Python SDK:

```python
marketplace = client.organization.plugin_marketplaces.update(
    "marketplace_01Lp8uM5qS1yG6tV3aW4kQ7r",
    default_installation_preference="available",
)
```

The trace it leaves is small. Plugins in the marketplace get no events of their own, and their `updated_at` values stay put.

Validation is a dry run despite the HTTP method. `validate_repository` reads a public GitHub repository; `validate_archive` reads an uploaded `.zip` of the marketplace directory and covers private repositories and other hosts. The report is identical in shape: whether `marketplace.json` is well-formed, which plugins would be skipped and for what reason, and which carry warnings.

What validation does consume is rate limit. Every call is counted as a read, and the pair share an allowance of 10 validations a minute for the organization. A key holding only `read:org_audit` or `read:compliance_org_data` cannot call either one.